**`originals` and `views` in the Claude Cookbook zoom tool (Python)**

`originals` and `views` are the two image lists that the Claude Cookbook zoom-tool pattern keeps. `originals` holds the full-resolution images, which the tool crops from. `views` holds the copies produced by `prepare_image()`, a notebook helper that resizes an image to exactly the size Claude will see. A view's size defines the coordinate space of each zoom request. The `zoom` function closes over both lists.

```python
originals = images
views = [prepare_image(image) for image in originals]

# inside zoom():
return handle_zoom(originals[image_index], views[image_index].size, x1, y1, x2, y2)
```

`handle_zoom()` is the notebook helper that crops and magnifies the region.